Blue marks an input and black marks a formula in the comps workbook, a rule written as "Blue = inputs, Black = formulas". Any input typed in as a hardcoded number carries a cell comment stating where it came from, and formulas point to cells instead of embedding values. These conventions are checked before delivery as part of the quality checklist in `/comps`, the comparable company analysis command in Anthropic's GitHub repository anthropics/financial-services.